To test a Claude Cookbooks contribution on their own machine, a contributor needs one command for the notebooks and one for the pre-commit hooks, the checks that otherwise run automatically before each commit. All notebooks are checked with:

```bash
uv run python scripts/validate_notebooks.py
```

Pre-commit is applied to every file with:

```bash
uv run pre-commit run --all-files
```

Together the pair make up what CONTRIBUTING.md in anthropics/claude-cookbooks calls the validation suite for local testing.